A dance school's Go service estimates what its choreography-notes agent has spent by multiplying tokens in a spreadsheet formula. The owner wants a simple comparison of amount used against amount allowed.

Claude Managed Agents (beta) already reports both on the session object. It carries `budget` and `usage`, named `Budget` and `Usage` in Go and C#. The consumed list cost, meaning spend priced at public list rates, is `usage.list_cost` (`Usage.ListCost` in Go), and the cap is the budget's `max_list_cost` (`MaxListCost`). When the session pauses with `budget_reached`, the used figure is expected to read at or a fraction past the cap. A session capped at `"50"` cents can pause at `"53"`, because the request that crossed the cap completed before the pause. That overshoot is not a billing error. List cost also differs from contracted price, so negotiated discounts might leave billed spend below the cap.